**The Mermaid Chart connector with Claude**

Mermaid Chart is a connector that Claude can use to export a flowchart it created as an artifact. With it, Claude converts the artifact flowchart to Mermaid.js, an editable format. Claude can also generate an editable playground link to share with a team, and it can provide the raw Mermaid code. That code is portable, so it can be embedded in docs or exported to other platforms.